Comments pour into a gardening forum around the clock, and a moderation service checks each one on the Claude API against the same lengthy community rules. Someone on the team proposes keeping those rules stored for a full hour, reasoning that longer must be safer.

For continuous traffic like this, the 1-hour prompt cache TTL adds only a higher write price: 2× base input, versus 1.25× for the default 5-minute TTL. Every request that reads the cached rules refreshes the entry, so with requests starting under 5 minutes apart it never expires. The 5-minute TTL is strictly cheaper, and it needs no `ttl` field:

```json
"cache_control": {"type": "ephemeral"}
```

Agent loops whose turns generate in well under 5 minutes follow the same reasoning. The 1-hour TTL pays off only for start-to-start gaps of 5-60 minutes.